A cluster's admission policy bans kubelet-issued credentials inside sandbox pods, as the GKE add-on does. Its administrator asks how a pod can still prove who it is, and whether a copied secret would work from elsewhere.

The direct path of `cma-dispatcher` (anthropics/anthropic-cli, `-claim-mode direct`) is built for this case. Each sandbox gets its own nonce, and the pod sends it in the `X-CMA-Assignment-Nonce` header of `GET /work-item`. The dispatcher accepts the request only when all of these hold: the nonce matches a live sandbox in a constant-time compare, the request's TCP peer address is the address of that sandbox's pod, and the pod is observed Running.

A correct nonce sent from another address is therefore refused, as is a request for a deleted pod or one whose address changed. Every ambiguity fails closed.